The operations director at a Medicaid plan hears that a claims screening has just finished. Her first question is whether anything about the flagged providers has already gone out to anyone, or whether her team still decides what happens next.

Her team still decides. The fraud-detection skill in Anthropic's anthropics/healthcare repository tells Claude to render packets for review. The packets are written to a local output folder:

```
$CLAUDE_HEALTHCARE_DATA/fraud-detection/out/
```

Here `$CLAUDE_HEALTHCARE_DATA` is the parent directory for the skill's data. The skill states that the model does not send or publish the packets on its own. What happens to them is left to the workflow of the payer's SIU, the team that investigates referrals. The director can tell her staff that the results are files in that folder, waiting for their own process.